A florist has wages due and a batch of supplier payments queued in the same week. His question is simple: will there be enough in the bank on payday?

The cash line on the run sheet of the payroll-prep skill, part of Anthropic's Small Business plugin, addresses whether the business can afford the total. With cash data available, it states the account balance, how much the payroll run takes and on what date. The skill's example opens "Account balance is USD 31,400. This run takes USD 10,652 on the 20th." It then names another payment run that is queued and says what would be left in the account.

If Claude has no cash data for the florist, the line says so and gives the amount needed by the pay date:

> I do not have a current balance. This run needs USD 10,652 in the account by the 20th.